Priya builds an agent on the Claude API that studies competitors for a market research firm. It keeps notes between runs, but the notes are mostly long pasted passages from annual reports. She has been trimming them by hand every evening.

Her agent uses Claude's memory tool (`memory_20250818`), which lets it write to persistent external storage that outlasts a context window. What gets written there can be steered with a plain system-prompt instruction, and the general form names a topic: "Only write down information relevant to <topic> in your memory system." A research agent can also be told which kind of content to keep. In Python, her system prompt now includes both:

```python
system_prompt = (
    "Only write down information relevant to competitor pricing in your memory system. "
    "Save comparative findings and key figures, not raw document contents."
)
```